To stop her coding assistant from suggesting outdated calls, a developer building a bike-repair chatbot keeps a text file of pasted API snippets and feeds it to Claude at the start of each day. The file goes stale, and a teammate who writes the backend in another language cannot use it.

The Claude API skill replaces that file. Anthropic released it on April 29, 2026 as an open-source Agent Skill that gives Claude up-to-date reference material for building on the Messages API and on Claude Managed Agents. It covers eight languages.

There are two ways to get it. The skill was bundled with Claude Code, so a developer working there already has it. It was also published in the Anthropic skills repository:

```
https://github.com/anthropics/skills/tree/main/skills/claude-api
```